A standing rule in Claude Duet, a proactive agent, is set by telling it once which steps it can take on its own. The rule keeps work from waiting on a simple yes while the user is away. Even with standing rules in place, Claude Duet is still designed to check in before taking high-risk actions. The recommended approach is to start with steps that are easy to undo and add more rules after reviewing its work.